`requiredMaximumVersion`, in a device's Claude Code managed settings, sets the newest Claude Code version allowed. It affects Claude Desktop with Claude for Government because the app's agent helper contains the Claude Code that runs Chat, Cowork, and Code, and an app update can bring a version above the limit. Sessions then fail with **Claude Code crashed**, **Claude Code couldn't start** (in Chat and Cowork from Claude Desktop 5.1231.0), or **Managed settings kept Claude Code from starting**. The `main.log` file says Claude Code "is newer than the maximum version allowed by your organization". Raise or remove the setting on the device.